An owner's attention for approving changes is wasted on a product that sells a single unit a year, however badly that listing scores. So the fix list follows sales instead of scores: products are ranked by units sold or revenue across the last 90 days, work starts with the highest, and Claude is to state openly that it is working in that order. Anthropic's Small Business plugin gives this instruction in the catalog refresh of its `seo-ai-visibility` skill.